**Checkboxes or a single choice?**

At a landscaping firm whose staff use claude.ai under Claude Enterprise, a developer builds an internal request form for new accounts. His first draft shows the roles as checkboxes, with "admin" and "developer" copied from his API project, and lets a manager tick several.

Two things need to change. In a Claude Enterprise organization, the kind for using Claude apps such as claude.ai, each member has one organization role, so the field takes a single choice. The example roles also differ: primary owner, organization owner, and user are Claude Enterprise organization roles, while admin and developer are examples from a Claude Console organization.

Those three are examples. He checks the Organization roles part of the User management page before fixing the options. Custom roles reach members through groups, which belong to the parent organization.